**For Linked billing, do cURL and the Anthropic SDK authenticate with the same environment variable?**

**Answer:** They use different ones, although both act as your operator service account, the account of your own that sends customer-billed requests in Linked billing (beta on the Claude API).

SDK and CLI code authenticates through federation. You put the service account's federation settings in environment variables, and one of them is `ANTHROPIC_IDENTITY_TOKEN_FILE`, which names the file holding the federation JWT.

cURL requests to the Claude API use the service account's access token, held in `ANTHROPIC_AUTH_TOKEN`.

Set `ANTHROPIC_AUTH_TOKEN` only in the environment where cURL runs, because it takes priority over federation wherever SDK or CLI code runs.